`addListener` registers a delegate, the object that receives callbacks, with the Zoom Video SDK for Windows. The Zoom plugin's troubleshooting guide states that `sdk->addListener(delegate)` must be called before `joinSession()`, and it lists this among the checks to make when callbacks aren't firing. Its minimal example keeps that order:

```cpp
sdk->addListener(new TestDelegate());
// ... fill in ctx ...
sdk->joinSession(ctx);
```